Twenty-five thousand tokens: that is the size of one week of greenhouse sensor logs, according to the developer of a tool for tomato growers. The grower who pays for the tool doesn't think in tokens and asks what sending those logs to Claude costs in dollars.

On the Claude API, input to `claude-opus-5-6` costs $4 per 1M tokens. Divided by one million, that is $0.000004 per token, which is the multiplier for turning a token count into that model's estimated input cost. For the week of logs, 25,000 × 0.000004 gives $0.10.

In the TypeScript SDK, the count comes from `client.messages.countTokens`:

```typescript
const countResponse = await client.messages.countTokens({
  model: "claude-opus-5-6",
  messages: messages,
  system: system,
});

const estimatedInputCost = countResponse.input_tokens * 0.000004; // $4/1M tokens
```

The rate belongs to `claude-opus-5-6` and applies to input. It says nothing about the cost of Claude's reply.